# Worked example: path prefixes for one Cloud Storage bucket in Claude Tag

An admin uses Claude Tag's federated agent access to let Claude, in a Slack channel, upload and download files in the bucket `example-reports` through a Google Cloud identity. The connection allows the host `storage.googleapis.com`, and the admin wants **Path prefixes**, the list of request paths set in the **Edit connection** dialog.

**First attempt: `/storage/`.** This is too broad. A Google service's Model Context Protocol (MCP) endpoint can sit on the same host as its REST API, and a prefix without the API version can cover it.

**Second attempt.** The admin adds the version and the separate upload and download paths:

```text
/storage/v1/
/upload/storage/v1/
/download/storage/v1/
```

Now Claude can't find `2024/may.csv`. Once this host has path prefixes, the Cloud Storage JSON API can't find objects with a slash in their name, and `gcloud storage` can't read objects in folders.

**Final list.** The admin adds the bucket's XML API path and has Claude use the XML API for those objects:

```text
/storage/v1/
/upload/storage/v1/
/download/storage/v1/
/example-reports/
```

The trailing slash on the last line has to stay. Without it, `/example-reports` also matches other buckets, such as `example-reports-private`. The cost is that `/example-reports/` doesn't cover a bulk delete sent to `/example-reports?delete`, so Claude deletes objects one at a time.

The admin saves a copy of this list, since removing the identity and connecting it again produces a connection with no **Path prefixes** limits, and the prefixes have to be entered again.